A developer messages Priya, the platform engineer, to say that a request through the company gateway tripped a filter on Amazon Bedrock. Several filters are configured, and Priya needs to learn which one reacted before she can decide whether to tune it.

Claude Code version 2.1.314 added `guardrail_trace` to Bedrock upstreams on the Claude apps gateway. An upstream is a destination to which the gateway sends requests. The option logs which Amazon Bedrock guardrail filter fired on a request. It does so without the matched text, so the log identifies the filter but does not show the words that set it off. Priya adds `guardrail_trace` to the Bedrock upstream, and the log then tells her which filter fired. To see the wording involved, she has to look somewhere other than this log.